Up to 30 meetings at once can be covered when a sales manager tracks team performance, finds areas for improvement and gives data-driven coaching from a single dashboard. Sales teams showed significant interest in this, according to CEO Raphael Allstadt, "as it allows them to scale coaching in ways that would have taken hours of manual effort before." The tool he was describing is the Claude-powered sales playbook monitoring system from his company, tl;dv.